Suppose an application sends a long report together with a few charts as images and asks for a written summary. The job calls for a model that reads text and images, answers in text, and has enough room for the material. With a 200K-token context window (roughly 150k words) and replies of up to 64K tokens on the synchronous Messages API, Claude Haiku 4.5 fits the job as long as the material stays within those limits.